MCP toolsets in Claude Managed Agents (beta) should carry `always_ask` in `default_config`, so any tool lacking its own policy, including one the MCP server adds later, waits for approval. Then set `auto` tool by tool in `configs`, for read-only and data-changing tools alike. A data-changing MCP tool gets `always_ask` instead if you cannot undo its changes outside the sandbox. Custom tools, which your application runs, follow a similar pattern: `auto`, or `always_ask` when effects are irreversible or relayed end-user text alone should not make them run.